**A reader's tour of one case in a hillclimb `report.html`**

Open a hillclimb eval report rendered from a v2 `state.json` and look at a single case, here one that asks a model to review a web page against a brief. The case's `Example` row lists five attachments, each an artifact with a `ref` and a `kind`:

```json
"attachments": [
  { "kind": "image", "ref": "inputs/mockup.png" },
  { "kind": "html",  "ref": "inputs/page.html" },
  { "kind": "pdf",   "ref": "inputs/brief.pdf" },
  { "kind": "json",  "ref": "inputs/config.json" },
  { "kind": "file",  "ref": "inputs/notes.docx" }
]
```

Assume that every file is small enough to be inlined, which means under 2 MB.

The mockup is drawn inline, which is the treatment for both `image` and `svg`. The page appears in its own scrollable iframe, and that frame is sandboxed. The brief opens in the browser's native PDF viewer inside an embed that you can scroll. The configuration is printed in a `<pre>` block, the container also used for `text` and `code`.

The notes have no preview. Word and PowerPoint files (docx, pptx) fall under `file`, the kind for anything that lacks its own, and the report offers a download/open chip for them. An attachment of kind `url` gets that chip as well.

Five artifacts take up a lot of space, and each one can be collapsed, since all kinds carry a Hide/Show toggle.